**Design note: a branch-aware Claude Code mod**

This mod registers two JavaScript hooks that both run `git branch --show-current`. One informs Claude, and the other restricts it.

The first handles `prompt.submit` and tells Claude the branch when a prompt mentions a pull request. Outside a git repository the command fails, so a nonzero `exitCode` sends the prompt on untouched.

```javascript
on('prompt.submit', async ($, e, next) => {
  if (!/\bPR\b|pull request/i.test(e.text)) return next(e)
  const git = await $.process.run(['git', 'branch', '--show-current'])
  if (git.exitCode !== 0) return next(e)
  return next({ ...e, context: [...(e.context ?? []), 'Current branch: ' + git.stdout.trim()] })
})
```

The second handles `tool.check`, where Claude Code decides whether a call may run. That event fires once the `PreToolUse` hooks have finished, ahead of the permission prompt, auto mode's classifier, or a `PermissionRequest` hook.

```javascript
on('tool.check', { tool: ['Bash', 'Monitor'] }, async ($, e, next) => {
  const decided = await next(e)
  if (!e.input.command?.includes('git push')) return decided
  const branch = await $.process.run(['git', 'branch', '--show-current'])
  if (branch.stdout.trim() !== 'main') return decided
  return { decision: 'deny', reason: 'Push from a branch other than main' }
})
```

The two hooks read different fields. The prompt is in `e.text`, while a `tool.check` hook finds the tool's arguments under `e.input`, which makes the Bash command `e.input.command`.

On `main`, the second hook denies the push even if a rule allows `git push`. Pushes from other branches and all other commands keep their usual decision.

The design has a known limit. Matching is done on the command's text, so the hook serves as a reminder for Claude and not as a guarantee. Stopping pushes to `main` for everyone is a job for branch protection on the Git host.